Archiving an MCP tunnel never frees its hostname for another tunnel. Anthropic assigns each tunnel a hostname that is unique globally, and the name stays out of circulation even once the tunnel has been archived, for instance through the Claude Admin API's deprecated beta endpoint `POST /v1/organizations/tunnels/{tunnel_id}/archive`. A replacement tunnel will consequently have a different hostname. In the `BetaOrganizationTunnel` object, this non-reusable value is the `domain` field.